Why does Anthropic's example program for background tool calls send its own requests to the Claude Messages API, with no SDK helper driving the conversation? The program uses async tools, where slow work such as a test run continues in the background, and it has to answer wait calls and send late results itself. The SDK's tool runner doesn't support async tools, which leaves a custom loop over the Messages API as the way to use them.